A pub-quiz app on Claude Haiku 4.5 types the opening brace of the model's reply itself so that questions come back as data. It also sets `output_format` and sends several old beta headers. The developer is moving to Claude Sonnet 5.6.

Writing the start of the reply is an assistant prefill, and it must be replaced. That step appears only for Claude Sonnet 4.5, Claude Sonnet 4 and Claude Haiku 4.5, along with checking how the code parses tool input and removing unneeded beta headers. `context-1m-2025-08-07` and `interleaved-thinking-2025-05-14` are dropped. `fine-grained-tool-streaming-2025-05-14` is replaced by `eager_input_streaming: true` on each user-defined tool that needs it; with a computer use or browser use toolset, that header returns a 400 error.

Replacing the `output_format` parameter is narrower still, listed only for Claude Sonnet 4.5 and Claude Haiku 4.5. The quiz app needs all four steps.